**A repo is already in my Bundle's read-only list. If I put it in the write list, surely the Claude Tag API doesn't see it as new?**

It does. The Claude Tag API (beta, Claude Enterprise organizations only) judges "added" one list at a time: an entry counts as added if a current read doesn't show it in the same list. A repository that appears in `read_only_repositories` but not in `repositories`, the write access list, is therefore an added entry once you send it in `repositories`.

The definition matters because repository errors, which have status `400`, come from requests that contain an added entry. To predict which entries count, read the Bundle's repositories first and compare each list that you plan to send with the same list in that read.